**True or false: credentials that administer a Claude organization**

An Admin API key manages and reports on an organization instead of calling Claude. An `org:admin` access token is a short-lived alternative for Claude Console organizations. Decide on each statement before reading the verdict.

**"An `org:admin` token can be sent in either of two headers."** False. A token travels in the `Authorization` header as `Bearer <credential>`. An Admin API key works in that same header, and it is the key that has a second option, `x-api-key`.

**"An Analytics API key is a different credential type from an Enterprise Admin API key."** False. The name describes an Enterprise Admin API key whose only scope is `read:analytics`. In the same way, Compliance Access Key is the name for one that holds Compliance API scopes and nothing else.

**"The organization webhooks endpoints care which workspace a token is scoped to."** True. They accept an `org:admin` token scoped to the default workspace or to no workspace. Signing in through the `ant` CLI with `--scope "org:admin"`, rather than `--admin`, produces a token with no workspace scope. The resulting profile can't call Claude or run your usual commands.

**"A lost secret can be read again in claude.ai."** False. The complete value, which begins with `sk-ant-api01-`, appears once, when the Enterprise Admin API key is created. Copy it into a secrets manager at that moment.

**"A key made in claude.ai today serves one organization."** True. It covers only the creator's own organization, so a company without Centralized Management creates a separate key in each organization under its parent. Existing keys from claude.ai or the Claude Console that already work across all organizations keep that reach.